# Three mistakes to avoid when Azure workloads federate with the Claude API

With Workload Identity Federation, an Azure workload trades a Microsoft Entra ID token for an Anthropic access token. The audience is an app registration that represents the Claude API in your tenant.

**Naming the audience after Anthropic's domain.** Entra permits `https://` identifier URIs only on domains your tenant has verified, so most tenants cannot register `https://api.anthropic.com`. The `api://<APP_ID>` form is accepted everywhere:

```bash
APP_ID=$(az ad app create --display-name claude-api-federation --query appId -o tsv)
az ad app update --id "$APP_ID" \
  --identifier-uris "api://$APP_ID" \
  --set api.requestedAccessTokenVersion=2
az ad sp create --id "$APP_ID"
```

The last command creates the service principal that lets the audience resolve. While the audience is missing, requests fail with "resource not found in tenant": managed identity endpoints report `AADSTS50001`, and the Entra token endpoint reports `AADSTS500011`.

**Assuming the instance metadata address works on every host.** App Service, Functions and Container Apps cannot reach the Azure Instance Metadata Service (IMDS). Code there takes its URL from the `IDENTITY_ENDPOINT` environment variable, passes `api-version=2019-08-01`, and copies the value of `IDENTITY_HEADER` into the `X-IDENTITY-HEADER` request header.

**Letting Azure choose the identity.** A resource with several user-assigned managed identities needs `client_id=<IDENTITY_CLIENT_ID>` in the token request, and Azure advises including it in every case. If the parameter is omitted and a system-assigned identity is enabled, Azure quietly returns a token for that identity, which then fails the `oid` match in the Anthropic federation rule. If no system-assigned identity is enabled, the token request itself fails from the moment a second user-assigned identity is attached.